# One OAuth scope for every Google request in Claude Tag

Federated agent access is the Claude Tag feature that connects Claude to a gateway, an AWS role, a Google Cloud identity, or an authorization server. For a Google Cloud identity, a token exchange gives Claude the credential it uses to call Google's APIs. That exchange always asks for the same OAuth scope, `https://www.googleapis.com/auth/cloud-platform`, and no setting changes it.

The fixed scope divides Google's APIs into two groups.

**Google Cloud APIs** accept the `cloud-platform` scope. IAM then decides what the credential can do. If Cloud Storage or another Google Cloud API answers 403, the scope is not the reason, and the things to examine are the IAM permission and any VPC Service Controls perimeter. A perimeter identifies itself in Google's error text:

```
Request is prohibited by organization's policy
```

The remedy for that error is an ingress rule for the API that Claude called.

**APIs that need an OAuth scope of their own**, such as the Google Drive, Calendar, and Gmail APIs, answer 403 for insufficient scopes no matter what IAM allows. A 403 from one of them is caused by the OAuth scope, so granting more IAM permissions has no effect. A federated connection cannot reach these APIs, and Drive, Calendar, or Gmail has to be connected to Claude Tag another way.

A channel can end up with both that separate connection and the federated one. In that case, configure them so that the two do not cover the same host.